**Q: How does the stock chart in the S&P Global earnings preview know where past earnings calls fell?**

Phase 5 of the `earnings-preview-single` skill, part of the partner-built S&P Global plugin in Anthropic's `anthropics/financial-services` repository, collects earnings history specifically for chart annotations. Claude calls `get_earnings_from_identifiers` to gather past earnings dates that fall within the 12-month price window, then immediately writes them to `/tmp/earnings-preview/earnings-dates.csv`. The file has four columns: ticker, earnings_date, call_name and source. The skill's sample shows the layout:

```
ticker,earnings_date,call_name,source
D,2025-05-02,Q1 2025 Earnings Call,get_earnings_from_identifiers(identifier='D')
D,2025-08-01,Q2 2025 Earnings Call,get_earnings_from_identifiers(identifier='D')
D,2025-10-31,Q3 2025 Earnings Call,get_earnings_from_identifiers(identifier='D')
```